Retryable errors in the Anthropic PHP SDK are the failures after which the library sends a Claude API request again on its own. The group consists of connection errors, timeouts, 408 Request Timeout, 409 Conflict, 429 Too Many Requests and 5xx server errors. The status code does not always have the last word: when a response carries an `x-should-retry` header with the value `true` or `false`, the SDK follows that header instead of the status.